A technical writer set up a lighter review for documentation, and it works for `README.md` but not for `docs/guide/setup.md`. His rule in the Claude Approvals policy file, `.claude/approvals.yml`, lists `*.md` under `paths`, the patterns for the changed files that a rule matches.

Each pattern is a path from the directory that holds the `.claude` folder. `*.md` therefore matches only the Markdown files beside that folder. Matching at any depth takes `**/*.md`:

```yaml
# under rules
  - purpose: "A Markdown change takes one person."
    paths: ["**/*.md"]
    verdict: { claude: comments, seats: 1 }
```

The same starting point holds in subdirectories: in `services/billing/.claude/approvals.yml`, `api/**` matches the files under `services/billing/api/`. When he reorganizes pages, a moved file counts at both its old path and its new one, so rules matching either location match the change.